Filling in the "service name" field while setting up a VPC connection, an infrastructure engineer for a freight-quote engine pasted the Claude hostname from the application config. That is the wrong string for this field.

AWS PrivateLink connects a VPC to the Claude Platform on AWS endpoint through an interface VPC endpoint, which must be created in the workspace's AWS region. The endpoint service name has its own format:

```text
com.amazonaws.{region}.aws-external-anthropic
```

For a workspace in `us-east-2`, the engineer enters `com.amazonaws.us-east-2.aws-external-anthropic`. The hostname in the base URL, `aws-external-anthropic.{region}.api.aws`, is a different string: it is the service's private DNS name and belongs in requests, not in the service name field. AWS's own documentation on interface VPC endpoints covers the creation procedure.